**Claude's answers come back in a different shape every time I call the API. What can I do about it through prompting?**

Claude Platform offers four prompting techniques for output consistency. You can specify the exact format, defining it in JSON, XML or a custom template. You can prefill the response, which means writing the opening of the `Assistant` turn yourself. You can constrain the output with examples of what you want. And you can ground answers in retrieval.

Two caveats affect which one you pick. Prefilling is not supported on Claude 4.6 and later models or on Claude Mythos Preview. And if your goal is JSON that follows a schema, use the structured outputs feature instead of these techniques, unless you need more flexibility than a schema allows.